The new projects experience has its session transcripts served by the remote session endpoints of the Compliance API. Its sessions are classed as remote sessions wherever they run, so the place of execution does not change which endpoints to call. The remote session endpoints are content endpoints, which means they serve Claude Enterprise data only and need a Compliance Access Key carrying the relevant scope.